**Decision guide: which part of the Spotify Ads API plugin fits the task?**

The Spotify Ads API plugin in the Claude marketplace divides its work among named parts. The questions below match a task to the part whose description covers it.

**Does the task concern a business or an ad account?** That is the territory of account-admin. It discovers businesses and accounts, inspects or updates supported profile and billing fields, creates businesses or ad accounts, and lists members.

**Is it about creative files?** The assets component uploads, lists and manages Spotify Ads API creative assets, meaning the audio, video and images for ad campaigns.

**Is it about audiences?** Turn to the audiences component. It uploads or replaces customer lists, creates custom audiences based on web events or ad engagement, and creates lookalikes. Existing audiences can be listed, fetched and edited with it, and it also inspects eligible datasets.

**Is it a common Spotify advertising request?** The Spotify Ads API Reference skill is meant for requests such as "manage Spotify ads", "pull Spotify ad reports", "upload ad assets", "set up ad sets or ads", "create a Spotify ad campaign" or "call the Spotify Ads API".

**Has the task been described in natural language, with the API calls still to be worked out?** The plugin's agent, spotify-ads-request-builder, exists for this case: it is used when a user describes an advertising task and needs it translated into Spotify Ads API calls.